A vault in Claude Managed Agents (beta) holds credentials for the URLs of an agent's MCP (Model Context Protocol) servers. It takes effect when a session is created: Python code passes the vault's ID in the `vault_ids` list of `client.beta.sessions.create`. Because the parameter is a list, one session can attach a single vault or several.

```python
session = client.beta.sessions.create(
    agent=agent.id,
    environment_id=environment.id,
    async_tools={"type": "enabled"},
    vault_ids=[vault.id],
)
```